Advisors and financial professionals are the audience named by Jump's entry in the Claude marketplace. That entry carries the tagline "Trusted AI for advisors & financial professionals" and opens its description by calling Jump the #1 AI platform for that same audience. The "#1" wording is how the listing presents the product. An "Add to Claude" link on the page leads to the Jump connector.